# Briefing: Steps and Tools of the review-pr Command

The `review-pr` slash command in anthropics/claude-cookbooks directs Claude through a pull request (PR) review in six steps. This briefing matches each step to the entries in the command's `allowed-tools` frontmatter field that it calls on. `$ARGUMENTS` is the PR number or URL.

1. **Check out the PR.** Claude runs `gh pr checkout $ARGUMENTS`, which corresponds to `Bash(gh pr checkout:*)`.
2. **Gather PR context.** The commands are `gh pr view $ARGUMENTS` and `gh pr diff $ARGUMENTS`, matching `Bash(gh pr view:*)` and `Bash(gh pr diff:*)`.
3. **Review the code changes.** This step uses `Task` with `subagent_type: "code-reviewer"`, and the agent receives the diff and the changed files.
4. **Present the review.** Claude shows the result to the user in a fixed format.
5. **Ask about posting.** The tool here is `AskUserQuestion`.
6. **Post the review if approved.** Posting relies on `Bash(gh pr review:*)`.

Five more entries appear in `allowed-tools` although no step names them: `Bash(git diff:*)`, `Bash(git log:*)`, `Read`, `Glob` and `Grep`.

The third step is a delegation: the analysis is handed to the code-reviewer agent. That agent examines five areas, namely code quality and best practices, potential bugs or issues, security concerns, performance considerations, and documentation and comments. The fourth step begins after that code review is complete.